Choosing a bucket for Enterprise Frontier Safeguards (beta) on Claude Platform on AWS is hard to reverse. A bucket that a workspace has begun using becomes tied to the organization, a tie to regard as permanent, and deleting its storage destination is no longer possible. Switching buckets requires asking your Anthropic account team first. While the workspace stays on the feature, you also can't empty the saved setting that receives your team's readable records, **Safety Case and Transcript storage**.